A junior developer at a plant-nursery ordering site has been asked to write a runbook for the day the Claude-account login goes to Anthropic. She needs to know which screens to expect.

For an OAuth app using Sign in with Claude, a beta service, submission begins with **Submit for review** on the app's page in the Claude Console. A dialog box opens, and each of these parts may or may not appear:

- **Prove your domain:** Add the TXT record that it gives you where you manage the domain's DNS, click **Check**, and click **Continue** when the domain reads **Proven**.
- **Include your connectors:** This submits connectors with the app's review.
- A checkbox to accept terms: Select it.

The runbook's last line is a second click on **Submit for review**, which sends the app.